Two requirements arrive together for a warehouse's shift-handover agent, built in Go. One rule about permissions should be the baseline for the whole tool collection, and one particular tool, searching the web, should be off. The developer wonders whether both belong in the same list.

They go in different fields. Claude Managed Agents configures its agent toolset at two levels through `anthropic.BetaManagedAgentsAgentToolset20260401Params` in the Go SDK. `DefaultConfig` carries the toolset's default settings, such as `PermissionPolicy`. `Configs` carries settings for individual tools, such as web fetch and web search.

```go
toolset := &anthropic.BetaManagedAgentsAgentToolset20260401Params{
    DefaultConfig: anthropic.BetaManagedAgentsAgentToolsetDefaultConfigParams{
        PermissionPolicy: anthropic.BetaManagedAgentsAgentToolsetDefaultConfigParamsPermissionPolicyUnion{
            OfAuto: &anthropic.BetaManagedAgentsAutoPolicyParam{},
        },
    },
    Configs: []anthropic.BetaManagedAgentsAgentToolConfigParamsUnion{
        {OfWebSearch: &anthropic.BetaManagedAgentsWebSearchToolConfigParams{Enabled: anthropic.Bool(false)}},
    },
}
```

That value becomes the `OfAgentToolset20260401` variant of a `Tools` element in the beta call `client.Beta.Agents.New`.